The frontmatter (the settings block at the top of `SKILL.md`) of the solo skill in Anthropic's math-proof plugin for Claude Code includes these lines:

```
disable-model-invocation: true
disallowed-tools: WebSearch, WebFetch, AskUserQuestion
allowed-tools: Read, Write, Edit, Glob, Grep, Bash(mkdir *), Bash(cp *), Bash(cmp *)
```

The two web tools and AskUserQuestion are disallowed. The allowed list covers five file tools plus three shell command patterns, for `mkdir`, `cp` and `cmp`.